ngrok is the tool that the Zoom plugin's webhooks subscriptions reference recommends for local development of Zoom webhooks. Its job in that setting is to expose the developer's local endpoint. The reference, part of the partner-built Zoom plugin in Anthropic's `knowledge-work-plugins` repository, puts it first in its list on testing webhooks and gives this example command:

```bash
ngrok http 3000
```